**Removing a limit or refusing billed requests**

A tenant administrator in Claude for Government who wants an organization to have no limit on the 5-hour or 7-day window leaves that window's field empty. Typing zero does the opposite. The organization's requests billed to its billing account, the pool of credit it draws from, are then refused and stay refused until the value is raised or cleared. The first case is a blank spend cap, and the second is a $0 spend cap.